**Code review: maintenance requests for an organization webhook endpoint**

A pull request adds maintenance calls against the Admin API for organization webhooks (beta, Claude API). An endpoint here is a registered URL that receives the event types in its `enabled_events`.

*Request 1, meant to pause deliveries:*

```http
POST /v1/organizations/webhooks/{webhook_endpoint_id}
anthropic-beta: webhooks-2026-10-07

{"enabled_events": []}
```

**Reviewer:** The route is right, since updates are a `POST` to the endpoint's own path and can change `url`, `name`, `description`, `enabled_events`, or `state`. The body is wrong. An empty list clears nothing, and the endpoint retains its existing event types. Send `{"state": "disabled"}` to pause and `{"state": "enabled"}` to resume. Deleting the endpoint with `DELETE` on the same path also stops deliveries.

*Request 2, meant to add a recovery event to an endpoint that already receives `external_key.failed`:*

```json
{"enabled_events": ["external_key.recovered"]}
```

**Reviewer:** This overwrites the list, so `external_key.failed` would be removed. Fetch the endpoint with `GET /v1/organizations/webhooks/{webhook_endpoint_id}` and send the complete set:

```json
{"enabled_events": ["external_key.failed", "external_key.recovered"]}
```

*Request 3, scheduled for the day before the receiver's next deploy:*

```http
POST /v1/organizations/webhooks/{webhook_endpoint_id}/regenerate_signing_secret
anthropic-beta: webhooks-2026-10-07
```

**Reviewer:** Change the timing. The previous signing secret is invalid as soon as it is replaced. Everything delivered afterward is signed with the new secret, and that includes retries of events that occurred earlier. A receiver holding the old value for a day could not verify those signatures. Move the new secret from the response into the receiver immediately.